Beekeepers return to the same hive-log chat all season. The app's server keeps the assembled system prompt in memory only, so after every restart it builds the prompt again from whatever template is current, and old chats on Claude Haiku 5.5 lose their reasoning.

Claude Haiku 5.5 has preserved thinking: a `thinking` block's `signature` records the top-level `system` prompt along with the tools and earlier messages, and the Claude API requires a match on replay. A rebuilt prompt that differs drops the later reasoning or fails the request.

The remedy is to render the system prompt once, when the conversation starts, and save the resulting bytes alongside the transcript. Each later request of that conversation sends the saved bytes, not what the current turn would render. That holds across restarts, deploys, template updates and new client versions.